# Code review: a script that migrates `.claude/` to a Claude Code plugin

The script under review, run from a project root, converts standalone Claude Code configuration into a plugin kept in a marketplace repository:

```bash
mkdir -p my-plugin/.claude-plugin
cp -r .claude/skills my-plugin/.claude-plugin/
claude --plugin-dir ./my-marketplace
```

**Line 1.** Correct: the plugin directory is created alongside `.claude/`. Follow it by writing the manifest, the file that names the plugin, at `my-plugin/.claude-plugin/plugin.json`:

```json
{"name": "my-plugin", "description": "Migrated from standalone configuration", "version": "1.0.0"}
```

**Line 2.** The destination is wrong. With `skills/` inside `.claude-plugin/`, the plugin loads but its skills are missing. Component directories belong at the plugin root, so copy whichever of these the project has and skip the rest:

```bash
cp -r .claude/commands my-plugin/
cp -r .claude/agents my-plugin/
cp -r .claude/skills my-plugin/
ls -a my-plugin
```

The listing should show each copied directory next to `.claude-plugin`. If you later add a `skills` entry to the manifest, aim it at a directory that contains `SKILL.md`, because an entry that points at a file produces the same symptom. After fixing either mistake while a session is running, run `/reload-plugins` there.

**Line 3.** `./my-marketplace` is a marketplace root, and `--plugin-dir` wants a plugin root, which is the directory containing `.claude-plugin/plugin.json` and folders such as `skills/`. Claude Code won't read `marketplace.json` from this path, so no plugin under `plugins/` loads, and the failure shows no error. Either add the marketplace or name one plugin's folder:

```bash
claude --plugin-dir ./my-plugin
```